A tech lead keeps finding that the type definitions in the web client no longer match what the server accepts, because each side wrote its own by hand. The Canopy build plan, a specification for a JIRA-like app in Anthropic's archived re:Invent 2025 demo repository `riv2025-long-horizon-coding-agent-demo`, answers this with one package, `@canopy/shared`, that both sides import.

The package depends on `zod` and treats its Zod schemas as the single source of truth for request and response types. They live in `src/schemas/`: `common.ts` (enums, pagination and error schemas), `project.ts`, `issue.ts`, `sprint.ts`, `board.ts`, `comment.ts` and `search.ts`. An `endpoints.ts` file holds a route map with typed requests and responses. The `types.ts` file consists of `z.infer<>` types derived from the schemas, and the plan marks them "NEVER manually written". The plan claims that, with both sides importing these types, a contract mismatch is impossible at compile time.